Effort-cut decisions in an eval-driven Claude cost-reduction search have one acceptable basis: aggregate non-inferiority over multiple runs. The term means that overall eval quality at the lower effort level, taken across several runs, is not worse than at the higher level. Per-case reads are never sufficient. Lowered effort does not break a stable list of cases; the failing cases differ from one run to the next, so inspecting any single case says little. This pattern reflects measurements on representative benchmark evals rather than one named Claude model, and it should be re-measured on the app's own eval.